A principal investigator is deciding whether his group can adopt an automated sequencing workflow as its routine method without further checks. He asks who is on the hook if the setup or the numbers are wrong. The disclaimer of the nextflow-development skill, which belongs to Anthropic's bio-research plugin and runs nf-core pipelines, addresses both points. It says the skill is intended for educational and research purposes and should not be considered production-ready without appropriate validation for the specific use case.

The disclaimer also assigns two responsibilities to users. They must ensure that their computing environment meets pipeline requirements, and they must verify analysis results. For this investigator, routine use would first need validation for his group's own use case. The skill includes an environment check, `python scripts/check_environment.py`, but the responsibility stays with his group.